**I found SEP-1577, "Sampling With Tools", and it's marked Final. Can I build my MCP client straight from it?**

Treat it as history, not as the rulebook. SEP-1577 is a Standards Track proposal for the Model Context Protocol (MCP), authored by Olivier Chafik and created on 2025-09-30. It did reach Final status, but Final means the text was preserved as a record of the design as it was accepted. Any change made to the protocol after finalization is absent from it. For requirements you can rely on, go to the current MCP specification and its changelog. The proposal remains useful for understanding why tool calling was added to sampling and how the accepted design was meant to work.